A consultant receives a client's statements with several blank cells and one figure that looks alarming. He wants a sound routine to follow before trusting any ratios drawn from them.

The analyzing-financial-statements skill in Anthropic's claude-cookbooks repository sets out five best practices. First, always validate data completeness before calculations, which is how the blank cells get noticed. Second, handle missing values appropriately, either by using industry averages or by excluding them. Third, consider industry context when interpreting ratios. Fourth, include period comparisons for trend analysis. Fifth, flag unusual or concerning ratios. For the consultant, that means checking for gaps first, choosing for each one between an industry average and exclusion, reading the results against the client's industry and earlier periods, and calling out any ratio the alarming figure distorts.